Claude Compliance API integrations are, by Anthropic's account, straightforward to enable for an organization that already uses one of the supported security and compliance platforms. The organization connects and configures its Claude instance. After that, Anthropic says, the data flows into the same dashboards and alerting workflows that the organization uses for everything else.